One Python file is all the owner of a small beekeeping-supply shop wants to maintain for the assistant that answers product questions. The developer's draft defines the assistant and starts a conversation in the same ten lines, on every customer message.

In Claude Managed Agents, where Anthropic hosts the agent loop and sandbox, that draft is the most common anti-pattern. An unguarded `agents.create()` beside `sessions.create()` makes a new agent per run. Integration code has two parts. Setup is a set of definition files synced with the `ant apply` command, which records the resulting IDs in `claude-lock.json`. Runtime is SDK code that starts a session (one run) on every invocation.

A single script still works if creation is guarded:

```python
import os

if not os.getenv("AGENT_ID"):
    ...  # environments.create(), agents.create(), save the IDs

# every run: sessions.create() with the saved IDs
```